**`last_checked_at` in `anthropic_beta_external_storage`**

`last_checked_at` is a read-only String that gives the time when a bucket's latest recorded check ran, written in RFC 3339 format. It belongs to the `anthropic_beta_external_storage` data source in the Anthropic Terraform provider, which represents a storage bucket in an organization's own cloud account that Anthropic writes inference data to. Three of the nested status schemas include it:

```
status.active.last_checked_at
status.available.last_checked_at
status.draining.last_checked_at
```